At Victor's apprenticeship nonprofit, three people wrote three documents. The budget funds two coaches, the activity plan assumes four, and the measurement plan tracks an outcome that was dropped months ago.

Planning documents created separately often struggle with consistency, and building them with Claude as one integrated Excel workbook addresses that. The logic model, which maps inputs and activities to outcomes, aligns with the evaluation plan. Resources match activities, and the SWOT analysis (strengths, weaknesses, opportunities, threats) drives strategic decisions. When one element is updated, related sections stay coherent because they belong to one framework. Victor describes the program to Claude once and asks for a single program design toolkit holding the program description, logic model, SWOT analysis, evaluation framework, resource planning and executive dashboard as connected sheets.